**`claude-opus-4-8` and `claude-opus-4-7`: thirteen shared advisors**

`claude-opus-4-8` and `claude-opus-4-7` draw on an identical set of 13 advisors when either is the executor (request `model`) in the Claude API's advisor tool (beta). Six are the Mythos and Fable models at 5.2, 5.1 and 5. The other seven are `claude-opus-5-6` (which requires data retention), `claude-opus-5-5`, `claude-opus-5`, `claude-sonnet-5-6`, `claude-sonnet-5-5`, `claude-opus-4-8` and `claude-opus-4-7`. Because both executors appear in that set, each can advise itself and the other.